An application that deletes or shortens old turns before sending its next Claude API request is editing conversation history in order to save tokens. The validity of that edit has to be confirmed before the change goes in. Following a published example is not enough: the cookbook's and the cost guide's recipes for pruning on the client side leave preserved thinking out of account. The authority on which history edits are valid is Anthropic's Preserved thinking page, and its rules take precedence over those recipes.